Troubleshooting member sign-in for the Claude for Microsoft 365 add-in, when sign-in is managed from the Enterprise Admin Console, begins with a screenshot. The admin asks the member for one and identifies the message it shows, which may be in the browser, such as "We couldn't verify your browser", or in the add-in, such as "Connection failed". After fixing the problem that the message points to, the admin asks the member to select "Try again" or to sign in again.